`templates/lessons.md` in Anthropic's On-Call Kit (the GitHub repository anthropics/oncall-kit) is the template for a file titled "the living incident log". Three parties shape the log over time. Phase 1 of oncall-setup, the kit's guided setup, seeds it from the team's own incident history. After every incident, the template has Claude append to it without asking, under rule 8 of the kit's CLAUDE.md. Humans prune it whenever they like. The kit is a reference implementation that is not maintained and does not accept contributions.